**What's the difference between `invalid_tag_value` and `tag_key_archived` in Claude Admin API project tags?**

Both are `400` error codes in the project tags beta (beta header `ce-project-tags-2026-10-09`), returned in `error.details.error_code`, but they point at different halves of a tag.

`invalid_tag_value` is about the value you sent. It breaks one of the rules for tag values, and the fix is to send a value that follows those rules.

`tag_key_archived` is about the key. The tag key named in your request is itself archived, so the key's status is what needs attention.

Neither error identifies the tag responsible when a request contains several. Sending the tags one at a time will reveal it, though each accepted request takes effect.